**I signed in to the `ant` CLI twice under a profile named `work`. Where does that data live, and did both sign-ins write the same things?**

Look under `$ANTHROPIC_CONFIG_DIR`, the CLI's configuration directory. Its default location depends on your operating system. The files are named after the profile, so for `work` you get:

```text
credentials/work.json
configs/work.json
```

The two sign-ins weren't identical. Every `ant auth login` writes credentials to `credentials/<profile>.json`, so both runs wrote `credentials/work.json`. The file `configs/<profile>.json` is created by a profile's first sign-in, so your first run is the one that created `configs/work.json`. Signing in under a new profile name gives that profile its own pair of files.